The Claude Code Managed Settings API is a beta organization API on the Claude platform, and all of its endpoints sit under one path prefix:

```
/v1/organizations/claude_code/managed_settings
```

It covers four things for an organization: the Claude Code managed settings mode, the RBAC Group order (`rbac_group_order`), the settings attached to individual RBAC Groups, and the default settings. These are reached through three sub-paths, named `configuration`, `rbac_groups` and `rbac_group_default`.